A shift supervisor runs the morning report twice because a corrected export arrived late, then wonders whether the trend now counts that day twice. In the Claude for Manufacturing plugin it does not.

A live dashboard keeps its history in the artifact's own database, with one record per production day for the Operations dashboard and one per NCR (a nonconformance write-up) for the Quality Register. Every write is a `set` by key through the `ArtifactData` tool. Because the key for that day is the same on both runs, the second run overwrites the first record and never adds another. The plugin's rules describe this as what keeps the pulse, the morning report, idempotent: repeating a run leaves one record per key. After the second run, the supervisor's day holds the corrected numbers, once.